An event-ticketing company wants organizers to sign up with one choice in Claude when they add its connector. The developer knows that her Claude Console organization has zero data retention, and she has found that she can't submit the connector for review there. She considers setting up a second organization just to get the request through.

There is a direct path instead: contact Anthropic support. For sign-up from your connector, a beta feature in which a Claude dialog box offers **Continue with Claude**, an organization can't submit connectors in the Console if it has a data setting such as zero data retention, HIPAA readiness, or a customer-managed encryption key. Anthropic support is where those organizations take the request.

She can try the flow first on the connector's test page on claude.ai, because testing doesn't start a review. When she's ready for review, she gets in touch with Anthropic support.